**I blocked curl with `Bash(curl *)` in Claude Code, yet a request still went out. Is the rule broken?**

Probably not. A `Bash` rule in `permissions.deny` is compared against the command exactly as Claude writes it, not against the program that eventually runs. `Bash(curl *)` therefore catches a command written as `curl` followed by arguments, but it misses the same program invoked by its full path, `/usr/bin/curl`, and it misses a call wrapped in a shell, like `sh -c 'curl …'`. Check how the command that ran was actually written. If it used one of those forms, the rule behaved as designed and simply never matched it.